**Go dev here: what do I call once the webhook fires?**

*Self-hosted sandbox, Claude Managed Agents, Go SDK. Event received. Now what?*

Drain the work queue and pass every work item you claim to `HandleItem()`. A work item is the unit that a self-hosted worker claims from the queue, and the trigger for draining is the `session.status_run_started` event.

`HandleItem()` covers the life of one item: it downloads the skills, runs the tool calls, posts the results back, and returns. Your handler then moves on to the next claimed item. The same method is named `handle_item()` in the Python SDK and `handleItem()` in the TypeScript SDK. If the session uses memory stores, also pass the item's secret as `WorkSecret`. These prebuilt workers are in beta.